Before approving a junior colleague's Zoom Team Chat bot, engineering lead Sofia wants a short checklist for the code that receives Zoom's event requests, known as webhooks.

The Team Chat webhook guide in the partner-built Zoom plugin, kept in Anthropic's knowledge-work-plugins repository, lists five best practices. The first is to always verify signatures, since an unverified endpoint is vulnerable to fake webhooks. The second is to respond quickly, because Zoom expects a 200 response within 3 seconds. The third is to handle all events gracefully, with a default case so that new events do not crash the handler. The fourth is to log webhook activity, recording the event name, a timestamp, the account and the user. The fifth is to use environment variables for secrets, reading `process.env.ZOOM_VERIFICATION_TOKEN` instead of hardcoding the token. Sofia can check her colleague's handler against each of the five in turn.